**Can Plugins be uploaded into this marketplace?**

Kwame, a data analyst, has a Plugin ready and asks his administrator whether it can be uploaded into the team's plugin marketplace. The administrator needs to check how that marketplace gets its contents.

Each item returned by `anthropic_beta_plugin_marketplaces`, a data source in the Anthropic Terraform provider (public beta), has a read-only `source` attribute saying where its Plugins come from. `manual` means they are uploaded. `github`, `gitlab` or `public_git` means they are synchronized from the Git repository the owner connected, and nothing can be uploaded into such a marketplace.

```hcl
data "anthropic_beta_plugin_marketplaces" "all" {}

output "origins" {
  value = { for m in data.anthropic_beta_plugin_marketplaces.all.items :
    m.id => m.source }
}
```

If the team's marketplace shows `github`, Kwame cannot upload there. A value the API does not yet name is returned as stored, and `directory`, Anthropic's own catalog, is not listed.